**Troubleshooting Claude Code's `/diff`: what each outcome means**

`/diff` belongs to the built-in `diff` mod and toggles a pane of the session's uncommitted changes.

**A line asks for a wider terminal.** The fullscreen layout is on and the terminal is under 110 columns, so nothing opens. Without that layout (`CLAUDE_CODE_NO_FLICKER=0`), the pane opens inline at any width, as a dialog with five file rows around the selected one (`❯`).

**The transcript says `Diff dialog dismissed`.** The inline dialog was closed with Escape. From a file opened with Enter, Escape first returns to the list and then closes.

**`/diff` reports no repository.** The session has no git repository, so nothing opens. The command still closes a pane that is open.

**The pane says `Diff unavailable` for an added repository.** The mod runs git directly only where the session started, since a repository's own settings can make git start other programs. Others go through `$.vcs.diff`, which can refuse, for example a repository the person hasn't trusted if its settings are unusual or commands run in a sandbox. The reason is displayed.

**The pane did not appear after an edit.** An open that nobody requested depends on its own fetch succeeding and listing a file, with the person neither opening nor closing the pane in between. This keeps it off empty states like `No changes this session`. It tries again when the fetch ends if an edit or shell command landed during it, and otherwise at the next one to land.

**A lockfile seems missing.** Lockfiles, generated files, test files and files changed before the session started are listed apart and stay folded until asked for.

**An old turn is absent.** The picker for earlier turns' edits lists no more than 63 turns, in pages.